In early 2026, a parking app's developer saw the message sorter fail on `claude-3-5-haiku-20241022`. He switched it to the older `claude-3-haiku-20240307`, was surprised that it worked, and left it. Two months later that one failed as well.

The retirement dates on the Claude API account for both events, since the newer model went first. Claude Haiku 3.5 was deprecated on December 19, 2025 and retired on February 19, 2026. Claude Haiku 3 was deprecated on that same February 19, 2026 and retired on April 20, 2026. Between those two retirements, Haiku 3 was deprecated, meaning still functional but no longer recommended, which is why the workaround held for a while.

Neither ID accepts requests on the Claude API now. Anthropic's recommended replacement for both models is `claude-haiku-4-5-20251001`, so that is the ID for the sorter.